Claude Platform on AWS, the Claude API operated by Anthropic and accessed through AWS, bills usage through AWS Marketplace in Claude Consumption Units rather than prepaid credits. Administrative tasks are divided among three places:

| Task | Where |
| --- | --- |
| Set spend limits | Claude Console |
| Request higher rate limits | Claude Console |
| Generate API keys | AWS Console |
| Manage organization membership | AWS IAM |